# Design note: one set of Claude Code managed settings for the terminal and Cowork

**Context.** Members use Claude Code in the terminal and Cowork (local mode), which is Cowork as a local session in Claude Desktop. Cowork runs Claude Code on the member's computer, so one set of managed settings affects both. This assumes that the Claude Desktop policy doesn't set `requireCoworkFullVmSandbox` to `true`.

**Delivery.** The settings go onto every computer, either as a `managed-settings.json` file or as a Claude Code policy from the device management tool. An Owner may also deliver the same keys from claude.ai as server-managed settings, but Cowork tasks never receive those, so the copy on the computer stays.

**Providers.** `allowedProviders` has to include `anthropic`. A list that omits it prevents every Cowork task from starting, while a list that includes it lets tasks start normally.

**Shell access.** A `permissions.deny` rule that names `Bash` without a pattern can't be treated as terminal-only. It also stops Claude from running shell commands in Cowork, so it is left out wherever Cowork tasks need the shell.

**MCP servers.** Setting `allowManagedMcpServersOnly` with an empty `allowedMcpServers` blocks the MCP servers that plugins provide in Cowork. The key has no effect on connectors or on Cowork's built-in tools, so the design doesn't count on it to restrict either of them.